**Q: Tinydot plugin: does /edit also make new pages?**

Creating pages is the job of a different command. The Tinydot plugin for Claude splits page work between two slash commands. The /draft command creates a new page in a tinydot site, and the /edit command edits an existing page in a tinydot site. If the page you want doesn't exist yet, /draft is the one to run. When the page is already part of the site and needs changes, /edit is the command described for that task.